**Compose stack, self-hosted Claude Managed Agents, upgrade tonight. Backup command, and from which directory?**

Work in the old Compose directory, with the stack's database still running and your `age` public key, `cma-backup.agepub`, alongside:

```bash
set -o pipefail
docker compose exec -T postgres sh -c 'pg_dump -U "$POSTGRES_USER" -d "$POSTGRES_DB" -Fc' \
  | age -r "$(cat cma-backup.agepub)" -o cma_server-<old-version>.dump.age
```

One placeholder changes: `<old-version>` becomes the number of the release you're upgrading from. Type `$POSTGRES_USER` and `$POSTGRES_DB` exactly as shown and don't swap in values. Because `age` overwrites existing files, confirm that the output name is free. Should the command print any error, fix the cause and run it again before going on with the upgrade.